Four credential types can be added to a Claude Tag Bundle through the Claude Tag API (beta, Claude Enterprise organizations only): `oauth2_jwt_bearer`, `gcp_service_account_key`, `basic` and `bearer`. A Bundle can also contain credentials whose `auth.type` is something else. API requests can retrieve those, while edits and deletion happen in claude.ai, because they are read-only. Two examples of such types are `oauth2_authorization_code` and `aws_sigv4`.